Halfway through a run, a school's timetable agent tries one approach after another and then stops with nothing delivered. The instruction was unambiguous, but the room-bookings file that it mentioned had never been mounted.

This is what a Claude Managed Agents session does when a tool, credential, data mount or piece of context is missing: it finds the gap mid-run, flails and gives up. A clear request doesn't make up for an absent resource. Reconcile the task against the setup before creating the session:

- Every action in the task maps to a configured tool or MCP server.
- Every MCP server has a credential in a vault, where Managed Agents stores credentials.
- Every file the task refers to is mounted, and every host it refers to is reachable.

For the timetable job, the third check would have caught the missing file.